Letting a Claude Managed Agents session run uncapped "just for now" does not work, because a session budget that has been removed can never be re-added. When the aim is more room with a ceiling still in force, the correct update changes the cap. When the aim is to drop the ceiling for good, the session is updated with `budget: null`, and listeners see that same `budget: null` on the `session.updated` event rather than a dedicated removal flag.